# Troubleshooting: an occasional slow turn in a screenshot-heavy Claude Code session

**Symptom.** You paste many screenshots or PDFs into Claude Code. Most turns are quick, but now and then one is slow, and afterward Claude cannot refer to an image you shared earlier.

**Background.** Claude Code relies on prompt caching: the API matches the start of each request, called the prefix, against content it recently processed and fully processes only what follows the match. A change inside the prefix forces everything after that point to be recomputed.

**Cause.** Two ceilings apply to attachments. The API restricts how many images and PDFs one request can carry, and Claude Code separately caps their combined size. Because of the size cap, a few large screenshots can reach a limit that would take more small ones to hit. When the upcoming request would cross either ceiling, Claude Code leaves a batch of older images and PDFs out of what it sends. The messages that held them are now different, so the conversation is reprocessed starting at the earliest altered message.

**What to expect.** Removal happens in batches, so the cost is one slower turn per batch, not a delay with every new screenshot.

**Fix for a missing image.** Claude can no longer see anything that was removed. Share the image again if Claude needs it.

**Rule out an expired cache.** A slow turn right after you step away has a different cause. Cached prefixes expire after a period of inactivity, and each request that hits the cache restarts the timer. After a long enough pause, the next request recomputes the full input and re-establishes the cache, regardless of how many images the session contains.